# Covered Models: Definition and Rationale

Anthropic gives the label "Covered Model" to a Claude model whose capabilities are a substantial step up from prior generations and create elevated risk if misused. Those capabilities may be in software engineering, agentic workflows, scientific reasoning or cybersecurity, among other areas. The designation means that the model warrants additional safeguards or other treatment. Claude Fable 5.2 and Claude Mythos 5.2 are two models that carry it.

## Why one request is not enough

Some forms of misuse cannot be recognized in an individual request and become detectable only across many requests. Safeguards for Covered Models therefore work over a retained window of usage data instead of examining a single request at a time.

Two default policies put this into practice:

1. **Retention.** Prompts sent to a Covered Model and the completions it returns are kept for a minimum of 30 days. They are then deleted automatically, with two exceptions: data that is subject to a safety investigation, and data that Anthropic is legally required to maintain.
2. **Review.** Automated safety systems, designed to flag harmful content, assess the retained data.

## Scope

The Covered Model policies on data handling, privacy and access attach only to models that Anthropic has designated. A Claude model that is not on the Covered Model list keeps running under the customer's existing agreement and whatever retention settings the customer has configured. An organization that uses Claude Fable 5.2 alongside an undesignated Claude model is thus under two sets of terms: the Covered Model policies for the first, and its existing agreement and settings for the second.